**The registry shows a value that the app can't see**

A Windows administrator at a credit union put an analyst's Claude settings under the current-user registry hive. The app still opens to the claude.ai sign-in page, and it reports the managed configuration as absent even though `reg query` finds a value on the machine side.

Claude Desktop on third-party (3P) on Windows ignores configuration in `HKCU\SOFTWARE\Policies\Claude` when machine policy is also present under `HKLM\SOFTWARE\Policies\Claude`. He can inspect the machine key:

```
reg query HKLM\SOFTWARE\Policies\Claude
```

The value's type is the detail to watch. A `REG_EXPAND_SZ` value under that `HKLM` key counts as machine policy even though the app can't read it. Such a value causes the `HKCU` settings to be ignored, appears in the `reg query` output, and leaves the app reporting the managed configuration as invalid or absent.